**Q: Reviewing a pull request where the Claude API retry list is `[429, 500, 529]`. Looks right to me. Approve?**

The list has the correct three statuses, but it needs one exclusion before you approve. Here is what each covers:

| Status | Error type | Retry? |
| --- | --- | --- |
| 429 | `rate_limit_error` | Yes, unless a monthly spend cap caused it |
| 500 | `api_error` | Yes |
| 529 | `overloaded_error` | Yes |

A 429 has two possible causes: too many requests, or a monthly spend cap. Only the first is retryable, so a check on the status number alone will keep resending calls that the cap blocks. Ask the author to treat the spend-cap 429 as a final failure. Nothing else should join the list, since 400, 401, 402, 403, 404 and 413 are all non-retryable.